**Q: New here. When a connector's dashboard or task board pops up in my Claude conversation, is it just a preview, or can I actually click things?**

You can click things. An interactive connector renders a live interface in Claude, and you can work with its elements directly:

- Filter, sort or drill into data.
- Toggle settings, check boxes or make selections.
- Confirm and execute actions, such as marking something complete, sending or saving.
- Expand and collapse sections of content.

On a task board, for instance, that could mean checking off a finished item without leaving the chat. The exact controls differ from one connector to the next, because each connector's developer chooses which views and actions to support.